**Q: Can Claude Mythos 5 take over a conversation that began on Claude Opus 5.5? What about one from Mythos Preview?**

It can take over either, but it keeps the reasoning only in the second case. Claude Mythos 5 and Claude Fable 5 read thinking blocks from each other, Claude Mythos Preview, Claude Opus 5, and the earlier group: Opus 4.8, Sonnet 5, Haiku 4.5, and earlier Opus, Sonnet, and Haiku models. Opus 5.5 isn't among them, so its blocks are dropped for the request and Mythos 5 answers without them.

For Mythos Preview conversations these two models are special. Fable 5 and Mythos 5 are the only switch targets that keep Mythos Preview's reasoning; a move to any other model goes without it.